**Q: For each AI opportunity it finds, what does the `ai-readiness` skill write down, and how aggressive is the time-savings estimate?**

Each leverage point, meaning a place where AI could be applied at a portfolio company, gets one line. The `ai-readiness` skill in Anthropic's anthropics/financial-services repository has Claude capture three things in that line: what the AI use case replaces, the FTE-hours (full-time-equivalent hours) saved per week, and whether it can be bought off the shelf or needs a light build. For the hours figure, the skill says to assume 30-50%, not 100%.